**Q: I'm in `bypassPermissions` mode, which I figured would skip this, yet Claude Code wants approval for a WebSocket watch. I do have an ask rule on Bash. Related?**

Yes. In Claude Code v2.1.319 or later, an ask rule written `Bash` or `Bash(*)` makes you approve a Monitor tool WebSocket watch. An allow rule, a `PreToolUse` hook, `bypassPermissions` mode, and the auto mode classifier can't approve it for you. A `PermissionRequest` hook can.

Where nobody can answer, such as in `dontAsk` mode, Claude Code denies the watch. To avoid the ask rule's prompt, narrow the rule to the commands you mean, such as `Bash(rm *)`.